# How to Warm the Claude API Prompt Cache While a User Types (Python, `AsyncAnthropic`)

Speculative prompt caching means creating the prompt cache entry for a large context before the user submits a question. These steps follow the Claude Cookbook recipe for the Anthropic Python SDK.

**1. Mark the context and write a warming function.** Put the large context in a text block carrying `cache_control`, and send it with `max_tokens` set to 1.

```python
import asyncio
import copy
from anthropic import AsyncAnthropic

MODEL = "claude-sonnet-5-5"
DEFAULT_CLIENT_ARGS = {
    "system": "You are an expert systems programmer helping analyze database internals.",
    "max_tokens": 4096,
}

initial_message = {
    "role": "user",
    "content": [
        {"type": "text", "text": large_context, "cache_control": {"type": "ephemeral"}}
    ],
}

async def sample_one_token(client: AsyncAnthropic, messages: list):
    args = copy.deepcopy(DEFAULT_CLIENT_ARGS)
    args["max_tokens"] = 1
    await client.messages.create(messages=messages, model=MODEL, **args)
```

Here `large_context` stands for your own text.

**2. Launch warming in the background, early.** The sooner it starts, the better; the moment a user focuses the input field is a suitable trigger.

```python
client = AsyncAnthropic()
cache_task = asyncio.create_task(sample_one_token(client, [initial_message]))
```

**3. Wait for warming once the user submits.** Awaiting the task guarantees that warming has finished before the real request goes out.

```python
await cache_task
```

**4. Build the real request from the warmed message.** A cache hit requires the two requests to carry exactly the same context. Deep-copy the message and add the question as a second text block that follows the cached one, leaving the cached block untouched.

```python
cached_message = copy.deepcopy(initial_message)
cached_message["content"].append(
    {"type": "text", "text": f"Answer the user's question: {user_question}"}
)
```

Send `cached_message` with the same `MODEL` and `DEFAULT_CLIENT_ARGS`, and the large context is read from the warm cache.